A PHP developer who wants to reach Claude from application code, and not from cURL in a terminal, can install a library for the job:

```bash
composer require "anthropic-ai/sdk" "guzzlehttp/guzzle:^7"
```

Programmers working in Python, C# or TypeScript have libraries of their own, as do those in further languages. When a question comes up about how one of these libraries is used, reference documentation is available for it. Claude Platform groups these client libraries under the name client SDKs.